**One laptop refuses the command that works on the others**

Sofia supports developers whose Claude Code requests pass through a company LLM gateway, configured with `ANTHROPIC_BASE_URL`. Each developer's saved claude.ai login is the active credential. On most machines, `/model sonnet[1m]` is accepted, but one engineer with an old install gets it rejected.

The installed version is a likely cause. The `[1m]` suffix requests a model's 1 million token context window. Before v2.1.229, Claude Code rejected `/model sonnet[1m]` in exactly this setup, a gateway plus an active claude.ai login, whenever it couldn't confirm usage credits on the account.

From v2.1.229 on, Claude Code doesn't check usage credits in that configuration. The `[1m]` options remain in `/model`, and the gateway decides whether the request succeeds. Sofia should check whether that engineer's Claude Code is older than v2.1.229 and move it to a later version.